# Annotated listing: a minimal weather-tool client in Python

The listing drives a Claude Managed Agents session (beta, header `managed-agents-2026-04-01`) that has one custom tool and no async tools. `call_tool` is your own function.

```python
with client.beta.sessions.events.stream(session.id) as stream:
    client.beta.sessions.events.send(                                    # A
        session.id,
        events=[{"type": "user.message",
                 "content": [{"type": "text", "text": "Will it rain in Oslo?"}]}],
    )
    for event in stream:
        match event.type:
            case "agent.custom_tool_use" if event.evaluated_permission == "allow":
                client.beta.sessions.events.send(                        # B
                    session.id,
                    events=[{"type": "user.custom_tool_result",
                             "custom_tool_use_id": event.id,
                             "content": [{"type": "text",
                                          "text": call_tool(event.name, event.input)}]}],
                )
            case "session.status_idle" if event.stop_reason.type != "requires_action":
                break                                                    # C
```

**A.** One method sends every event. Its `events` argument is a list even for a single message, and the text sits in a list of content blocks. The stream opens first because it delivers only events emitted after it opens.

**B.** The result goes out the moment the allowed call arrives. A session emits `session.status_idle` with `requires_action` when a call is unanswered and nothing else is left to do, listing the waiting calls in `stop_reason.event_ids`. Without async tools, that event still appears for a call answered early, and the client may disregard it.

**C.** The guard lets `requires_action` pass, so the loop keeps listening while calls are pending. It exits on `end_turn` or `budget_reached`.

**Limits.** This version omits calls whose `evaluated_permission` is `ask`, which need a `user.tool_confirmation` before the tool runs. Adding a simple approval branch leaves gaps: the tool would still run if the call closed during approval, for example after an interrupt or another client's denial. The loop also survives no dropped stream or restart and confirms no built-in or MCP tool. For production in Python, TypeScript, or Go, consider the SDK's tool runners, which reconnect for you.